# Questions and answers about Atlan's Analytics Agent plugin

Analytics Agent is a plugin by Atlan in the Claude marketplace that builds an agent to answer data questions.

**What does the Verified label on the plugin mean?**
Verified is a developer tier in the Claude marketplace, and Analytics Agent carries it. Plugins in this tier come from developers whose identity has been verified by Anthropic.

**Which skill answers a question about a trend or a total?**
That is `analytics-ask`. It handles totals, rates, trends and breakdowns, along with follow-up questions.

**Where do those answers come from?**
The `analytics-ask` skill can work from either of two places: metrics and saved queries in Atlan Trident, or a setup kept on the user's own machine.

**Can `analytics-ask` set things up as well?**
No. Setup is outside its purpose.

**How can a team find out whether the agent answers correctly?**
Someone asks to test or score accuracy, which calls for the `accuracy-check` skill. It tests the agent on an eval set, meaning a list of questions with known answers. The skill then scores the agent and gives an explanation for every answer that was wrong.

**What is the Analytics Toolkit, and should a user request it directly?**
The Analytics Toolkit is the `analytics-toolkit` skill. It holds the shared commands for a job's state, questions, sources, metrics and chips. One of these commands is run when an Analytics Agent skill says to run it. The toolkit is not intended to serve a request on its own.